**Deleting the artifact of a moved Claude Design project**

Deleting a moved project's artifact in Claude stops links to it from working and loses anything that existed only there, including changes, comments, and sharing set in Claude. Moving several standalone Claude Design projects at once, even with "Move everything," skips a project that already moved, deleted artifact or not. If someone else owns the artifact, such as the Primary Owner after the project's owner left, deletion means the project can't move again. Only the read-only standalone copy and its download remain.